**Q: What exactly does `build-agent` record about a task?**

The `build-agent` skill in Anthropic's Small Business plugin gives Claude a ten-field checklist for capturing an owner's task before building it into a skill. The fields are Task, Trigger, Frequency, Sources, Sequence, Rules, Judgment, Output, Never and Time. Judgment marks where the owner decides rather than the process, Never holds what the skill must not do on its own, and Time is how long the work takes by hand. The checklist in `reference/capture.md` reads:

```
Task:        <what the owner calls it>
Trigger:     <what makes them do it — a date, an email, a request>
Frequency:   <weekly, monthly, ad hoc>
Sources:     <every system, file, or inbox involved>
Sequence:    <steps, in order>
Rules:       <thresholds, exclusions, exceptions>
Judgment:    <where they decide, not the process>
Output:      <what exists at the end, and who sees it>
Never:       <what it must not do on its own>
Time:        <how long it takes by hand — this is the ROI number>
```